Finding the invites that went to one particular address does not require paging through every invite in the organization. The Claude API can filter by recipient address, and letter case does not affect the match, so `User@Example.com` matches an invite sent to `user@example.com`. The comparison is normalized and follows the same behavior as the Users list's filter of the same name. On `GET /v1/organizations/invites` (List Invites), that filter is the `email` query parameter.